How can a developer at a moving company check which private-network links its quoting agent used last year, now that several have been shut down? So far the answer has been to scroll through old chat messages.

Those links are MCP tunnels, a research preview feature on Claude Platform that routes traffic to MCP servers inside a private network, and shutting one down is called archiving. Archived tunnels stay visible in the Claude Console. On the MCP tunnels page (`platform.claude.com/workspaces/default/resources/mcp-tunnels`), select the relevant workspace in the sidebar picker and filter the list by either of two options:

- **Archived**
- **All**

Both filters show archived tunnels. The developer role is enough for this lookup, because it can view the MCP tunnels page and tunnel details. The entries are only a record, since archiving is permanent.